Grant deadlines kept an epidemiologist busy through the winter, and she now fears she missed the window to rescue the projects from her closed desktop research tool. For most people there is no such window. Work from the standalone Claude Science app can be added to Claude at any time at claude.ai/move-claude-science, including after app access has ended, and she can return to add more later.

Two conditions limit this. Organizations with HIPAA compliance enabled can't add work after March 31, 2027. On Team and Enterprise, an admin may need to allow members to add app work first, or adding may not be available for the organization yet. While she waits in either of those Team or Enterprise cases, she should keep the computer and its `.claude-science` folder intact, since it may have the only copy.